**What Resumable Messages is for**

Resumable Messages, a beta feature of the Claude API, lets a single assistant turn stretch across more than one request. If `claude-opus-5-6` is writing a 20,000-word guide and runs into its length limit partway through a sentence, the turn can pause and the API can return a resumption token. A later request that carries the token gets the remainder of that guide. The work already done is kept, and the model carries on from the stopping point without producing a fresh draft.